Launches dated within the next 30 days that probably need legal review can be surfaced without anyone typing a command. Anthropic's claude-for-legal Product Counsel Plugin includes an agent for this, which checks the launch tracker (Jira/Linear) and filters those tickets by the company's risk calibration table. It differs from the plugin's interactive commands in working on a schedule, with a default cadence of daily. The agent's name is launch-watcher.